Hannah manages an engineering team and has approval to grow it. Market numbers alone would leave her main questions open: how experienced the new people should be, where they should work, what to offer them, and how to improve interviews.

Those choices are written into the `talent-scan` command of the chief of staff agent example in Anthropic's `anthropics/claude-cookbooks` repository. After its list of market items to report on, the prompt tells Claude to give specific recommendations on four hiring decisions:

```
Provide specific recommendations on:
- Senior vs. junior hiring mix
- Remote vs. in-office strategy
- Compensation packages
- Interview process optimizations
```

Each line matches one of Hannah's questions. The first addresses the balance of senior and junior hires, the second remote versus office work, the third the pay package, and the fourth improvements to the interview process.